**Q: I'm putting together my first data pack, and the company runs factories rather than selling software. What operating figures does datapack-builder want for that kind of business?**

The datapack-builder skill, found in the investment-banking plugin of Anthropic's financial-services GitHub repository, has an adaptation for Manufacturing/Industrial companies. It calls for production capacity and capacity utilization %, units produced by product line, inventory turns, gross margin by product line, and order backlog. Formatting follows what each figure measures. Units and capacity are numbers without $, utilization is a percentage, and revenue and costs are currency.